# Where Enterprise Frontier Safeguards for customer traffic runs

Enterprise Frontier Safeguards (EFS) lets a company that serves Claude to its own customers give eligible customers access to supported models, with the safety data kept in a bucket held by the company or by the customer. This use of EFS is called customer traffic, as distinct from EFS for a company's own internal work.

One API carries this traffic. Every platform that supports EFS for customer traffic lists the Messages API and no other API. The status is also uniform: Beta on each of five platforms.

| Platform | API | Status |
| --- | --- | --- |
| Claude API | Messages API | Beta |
| Claude Models on Google Cloud (Anthropic managed) | Messages API | Beta |
| Amazon Bedrock (bedrock-runtime) | Messages API | Beta |
| Claude Platform on AWS | Messages API | Beta |
| Claude Models on Google Cloud (Google managed) | Messages API | Beta |

Model coverage is what varies. The Claude API and Claude Models on Google Cloud (Anthropic managed) use one identical list of 16 models, drawn from four families: three Fable, seven Opus, four Sonnet and two Haiku. Other platforms publish their own lists, and two of them are much shorter.

The starting procedure varies too. Amazon Bedrock (bedrock-runtime) has its own setup steps, and so does Claude Models on Google Cloud (Google managed). A company beginning on either of those platforms follows the steps written for that platform, since the main setup steps are written for Claude Platform.